A developer who says "I want to evaluate my Claude app" has not yet given enough to start building. Before any test cases or grader exist, the request has to narrow to one thing: the particular use-case or feature for which a number is needed first. An app-wide benchmark that tries to measure everything together is not the goal. The rule that captures this narrowing is one flow per eval.